**UserPromptSubmit (Claude Code hook event)**

UserPromptSubmit is the Claude Code hook event that runs when the user submits a prompt. According to the hook-development skill in Anthropic's plugin-dev toolkit, it is used to add context, validate prompts, or block them. The skill's example is a prompt-based hook, one evaluated by an LLM, that returns warnings when the prompt discusses auth, permissions, or API security:

```json
{
  "UserPromptSubmit": [
    {
      "matcher": "*",
      "hooks": [
        {
          "type": "prompt",
          "prompt": "Check if prompt requires security guidance. If discussing auth, permissions, or API security, return relevant warnings."
        }
      ]
    }
  ]
}
```